**Distributing approved workflows to a whole Claude organization**

An owner who wants every member to work from the same approved workflows can hand them out centrally as skills, without each person setting them up separately. Claude calls this organization-wide skill management, and the act of distributing a skill is called provisioning. The plans that offer it are Claude Team and Claude Enterprise.